The supported-model list for Resumable Messages, the Claude Platform beta feature for resuming a stopped turn, has these entries:

- Fable: `claude-fable-5-2`, `claude-fable-5-1`, `claude-fable-5`
- Mythos: `claude-mythos-5-2`, `claude-mythos-5-1`, `claude-mythos-5`
- Opus: `claude-opus-5-6`, `claude-opus-5-5`, `claude-opus-5`, `claude-opus-4-8`
- Sonnet: `claude-sonnet-5-6`, `claude-sonnet-5-5`, `claude-sonnet-5`
- Haiku: `claude-haiku-5-5`

A request to one of these models enables the feature with the beta header `resumption-2026-10-08`.